A request builder tuned for Claude Opus 4.6, or an older Opus model, may carry sampling controls and a fixed token allowance for reasoning. None of those settings should travel to `claude-fable-5-2`. Strip these from the Messages API request:

```text
temperature
top_p
top_k
thinking: {type: "enabled", budget_tokens: N}
```

Claude Fable 5.2 always uses adaptive thinking, deciding for itself when and how much to think, and it answers the manual budget form with a 400 error. The control you set in place of the budget is an effort level.